**What actually happens the moment our organization hits its tier's monthly spend cap? Overage charges? Slower responses?**

Claude API usage pauses. The monthly spend cap is the maximum your usage tier allows the organization to spend in a calendar month, and once you reach it, usage stays paused until 00:00 UTC on the first day of the next month. Reach the cap on August 20, for example, and access returns on September 1 at 00:00 UTC. Note that the time is UTC and not your local midnight. You don't have to wait it out: you can request a higher limit sooner, and moving to a higher tier restores access.